**Can't find `allowed_hosts` in the Go SDK**

*A Python colleague told me to fill in `allowed_hosts` on our Claude Managed Agents environment. I'm in Go and nothing has that name. Unsupported?*

Go has the list under a different casing: `AllowedHosts`. The host list for `limited` networking in Claude Managed Agents (beta) has three spellings, depending on the Anthropic SDK:

| Spelling | Where it is used |
| --- | --- |
| `AllowedHosts` | Go, C# |
| `allowedHosts` | Java, PHP |
| `allowed_hosts` | The general name, which your Python colleague uses |

All three refer to the same list. With `limited` networking it also applies to the web search and web fetch tools, even though those run outside the sandbox. An environment with no hosts listed gets no pages or search results from them, so add the hosts your agent needs.